Salesforce in Claude is a plugin aimed at sellers, which Anthropic introduced as new in an enterprise announcement titled "Bringing Salesforce into Claude." According to Anthropic, the plugin supports four kinds of sales work: researching companies, preparing for calls, reviewing pipeline, and drafting updates to the CRM (customer relationship management) system.